Marco, a game developer, has tried everything to get Claude to push over SSH. The Git host is allowed with no port, his corporate proxy permits port 22, his key file is readable, and he no longer relies on the SSH agent. Git still fails inside Claude Code's Bash sandbox, which restricts the files and hosts that Claude's shell commands can use.

He first removes the SSH entries he added to `sandbox.filesystem.allowRead`. Then he picks one of two fixes. One is switching to an HTTPS remote, done in a terminal outside Claude Code. The other is running the network Git commands unsandboxed by adding these patterns to `sandbox.excludedCommands`:

```json
["git fetch *", "git pull *", "git push *"]
```

Excluded Git commands can reach any host. Marco tells Claude to leave `cd` and `git -C` out of these commands, since either one can keep them sandboxed.